**Our accepted risk passed its end date last week, but the Compliance API Security posture response says `check_passing`, not `review_due`. Bug?**

No. The attestation's `state` reports one reason, and when several apply, the order of precedence is `check_passing`, then `setting_changed`, then `review_due`. Your check now passes, so that reason wins over the end date.

Each of the three means the attestation is not in effect. `check_passing` says the check passes, leaving no risk to accept. `setting_changed` says the check fails on a different value from the one whose risk was accepted, or that the accepted risk was already recorded as ended. `review_due` says the end date has come. Because `review_due` ranks last, filtering on it alone can miss attestations whose end date has also arrived.